**From a finished fix to a pull request that Claude keeps working on**

Priya has just fixed a date-parsing bug in her team's invoicing service. Her usual routine is to reread the diff, open the browser, create a merge request on GitLab, and then check back on it through the afternoon between other tasks. She wants to hand off that routine from the Claude Code session she already has open.

The command for this is `/ship` in Claude Code. It opens a pull request or merge request on GitHub, GitLab, Bitbucket, or Azure DevOps, so her GitLab repository is covered. Priya types it at the Claude Code prompt:

```text
/ship
```

Claude reviews her change and then continues to work on the merge request from her session. Claude Code calls this ongoing work a watch.